# Worked example: a reminder inside a task in Claude Desktop on 3P

Priya runs Claude Desktop on third-party (3P), version 20.12914.0, and has a task open in the Claude tab where Claude is drafting a project summary. A colleague's notes are still missing, so she writes, "Check on this again at 3:00 PM and finish the summary."

**Setting the reminder.** Reminders in Claude tab tasks need version 20.12914.0 or later, so her request works. Claude sets the reminder with no approval prompt. It could also have set one for itself, for instance to take another look at work in progress.

**At 3:00 PM.** Priya is in a meeting, and the app is open. Claude Desktop delivers the reminder into the task where it was set, and Claude continues working in that task although she is away.

**A step needs approval.** Although setting the reminder needed no permission, the work after it follows the task's permission mode. When a step raises a prompt, the prompt waits for Priya.

**If she had quit the app.** A reminder that falls due while Claude Desktop is closed goes out the next time the app opens.

**If Claude keeps checking.** Suppose the notes never arrive and Claude sets one reminder after another. Once 100 reminders have been set in a row without any message from Priya, Claude can't set another in that task.

**If she had asked in a chat.** Her version is too old for that. Reminders in chats, and in the run of a scheduled task (a saved prompt that runs on a schedule), arrive with Claude Desktop 20.24353.0.